Suppose a developer wants to understand how the parts of a physical mechanism fit and work together, and also wants an animation that explains it. The first need calls for reasoning about physical parts, and the second can be met by writing code that builds the animated explainer. Claude Opus 5.6 can do both. The same code-writing approach lets that model build simulations and 3D scenes as well.